**Q: We installed Claude Desktop on third-party (3P) on Linux from the offline package, yet it shows "Couldn't download Claude's workspace". Is the network really to blame?**

Not necessarily. On a Linux device with the offline package, the messages that normally signal a failed download can mean that a file in the package is damaged. That applies to the VM workspace messages, such as **Couldn't download Claude's workspace** and **Failed to start Claude's workspace**. It also applies to the messages about the Claude CLI binary (the agent helper), such as **Couldn't download Claude Code** and **Couldn't install Claude Code**. If a damaged file is the cause, repair the offline package on that device.